**Code review flagged `np.dot` on our Voyage AI vectors and asked for "proper cosine similarity." Who's right?**

The `np.dot` version is already correct. Voyage AI embeddings are normalized to length 1, which makes dot-product similarity and cosine similarity the same, so switching would not change the result. The dot product can also be computed more quickly.

```python
import numpy as np
import voyageai

vo = voyageai.Client()

documents = ["Tides follow the moon.", "Bread needs yeast."]
doc_embds = vo.embed(documents, model="voyage-4", input_type="document").embeddings
query_embd = vo.embed(["What causes tides?"], model="voyage-4", input_type="query").embeddings[0]

similarities = np.dot(doc_embds, query_embd)
```

Here `similarities` holds one score per document against the query. Should your reviewer suggest Euclidean distance instead, that yields rankings identical to cosine similarity for these unit-length vectors.